Five steps lead from a feature idea to a reviewed product requirements document (PRD) in Anthropic's product-management plugin. Three come before any drafting: understanding the feature, gathering context, and pulling context from connected tools. Generating the PRD is the fourth, and reviewing and iterating on the result is the last. This sequence is the workflow defined by the plugin's write-spec skill.